**What `subject_claim` selects**

`subject_claim` picks the ID that self-hosted Claude Managed Agents treats as a caller's subject. The server pairs that subject with the issuer entry's `name` to record who owns each resource. This matters when an upgrade from 0.17.0 or earlier forces an `http://` issuer onto HTTPS. Your first step is to confirm that every caller has the same subject at the HTTPS address. If any differ, stop and follow the documentation in the new release's archive. A changed provider, entry `name`, or subject can cut callers off from their resources or hand them someone else's.